**`disableRemotePreviewScripts` on computers with existing managed settings**

`disableRemotePreviewScripts`, the key that keeps SSH and WSL HTML previews in Claude Desktop from running scripts, goes into the Claude Code managed settings a computer already receives, if it receives any. In that case the existing `parentSettingsBehavior` value should be left untouched. A computer can have more than one MDM policy or managed settings file, and the key then belongs in the highest-ranked of them.